A computational biologist has been named to lead her group's trial of a new AI tool, and she is looking through her backlog for the first project to try it on.

Anthropic's Claude Science adoption roadmap gives a selection rule for pilot work: "Pick work where the value is obvious in the first session." It offers three examples. One is a single-cell dataset that would otherwise take three weeks. Another is a CRISPR screen analysis. The third is a literature synthesis ahead of a program review.

She can test each backlog item by asking whether one session with Claude Science would show a clear benefit. This choice is made in the foundation phase, the first of the roadmap's three phases. Among the signs that the roadmap expects in that phase are champions reporting back use cases and the first "this would have taken me three weeks" moments.